**Decision guide: beta or non-beta path in the Anthropic C# SDK**

Before writing a Claude API message request in C#, ask one question: is the feature behind an `anthropic-beta` header? Any feature that is counts as a beta feature, and the answer decides both the client path and the namespace.

| | Non-beta request | Beta request |
|---|---|---|
| Method | `client.Messages.Create` | `client.Beta.Messages.Create` |
| Namespace | `Anthropic.Models.Messages` | `Anthropic.Models.Beta.Messages` |
| User message type | `UserMessageParam` | `BetaUserMessageParam` |

**If the answer is no,** import `System`, `Anthropic` and `Anthropic.Models.Messages`, create the client with `AnthropicClient client = new();`, and send the ordinary request:

```csharp
var message = await client.Messages.Create(new MessageCreateParams
{
    Model = "claude-opus-5-6",
    MaxTokens = 1024,
    Messages = [ new UserMessageParam { Content = "Hello, Claude" } ],
});
Console.WriteLine(message);
```

**If the answer is yes,** import `Anthropic.Models.Beta.Messages` in place of the non-beta namespace and list the feature's flag in `Betas`:

```csharp
var response = await client.Beta.Messages.Create(new MessageCreateParams
{
    Model = "claude-opus-5-6",
    MaxTokens = 4096,
    Betas = ["<beta-flag>"],
    Messages = [ new BetaUserMessageParam { Content = "..." } ],
});
```

The overall shape of the request is the same on both paths. Each namespace defines its own `MessageCreateParams`, so the one in scope has to match the method you call.

**If the beta request also uses tools,** pass them on the beta `MessageCreateParams` as an array of `BetaToolUnion`: `Tools = new BetaToolUnion[] { new BetaSomeTool { ... } }`. Here `BetaSomeTool` is a placeholder for the specific beta tool type that the feature needs.